Long tool outputs keep arriving clipped in Hannah's dashboards. She analyzes telemetry for a research lab that uses Claude Desktop on 3P, the third-party deployment, and the content that tasks send to the lab's OpenTelemetry collector stops at 61,440 characters.

That number is the limit that tasks and Code sessions use when the managed-configuration key `otlpAttrMaxChars` is unset. The key, named "Telemetry attribute length limit" in the app and available since version 2.31226.0, sets the maximum length in characters of captured content. It takes an integer from 256 to 15,000,000, so Hannah's administrator could set it to 200000 to keep longer outputs.

In tasks and Code sessions the limit applies to model responses, tool content and raw API bodies. It does not apply to user prompts, so changing it will not alter their length.